**My pagination loop stops as soon as a page comes back short or empty. That's a safe way to know I've seen all the plugins, right?**

It isn't, and it can miss Plugins. List Plugins (`GET /v1/organizations/plugins`) in the Claude API, for Claude Enterprise organizations, returns `data`, an array of Plugins, and `next_page`, a token or null. A page can contain fewer than `limit` Plugins, or none at all, while `next_page` still holds a token. Base your loop on the token: send it as the `page` query parameter (maximum length 2048) in the following request, and stop only once `next_page` is null.

```bash
curl "https://api.anthropic.com/v1/organizations/plugins?page=page_MjAyNi0wOS0xNlQxNDowNTowOVo" \
    -H 'anthropic-version: 2026-10-21' \
    -H "Authorization: Bearer $ANTHROPIC_API_KEY"
```